Suppose Claude asks for a weather lookup and your loop body only prints the message. The assistant message and the lookup's result get appended for you, and the loop goes around again. Later Claude answers in text with no tool call, your body again changes nothing, and the loop ends. Had your body edited the conversation's messages, nothing would have been appended automatically and your version would have been used as is. These rules belong to the beta tool runner in the Claude SDKs, which applies them each time your loop body returns.